Not every capability on Claude Platform is in the standard API yet. Dynamic workflows in Claude Managed Agents, for instance, are in beta, and letting an agent orchestrate many other agents through a program it writes requires `managed-agents-2026-04-01`. That value is one case of the platform's general mechanism for early access to experimental features and new model capabilities, which is called a beta header.